At a consultancy, Aisha maintains a script that calls a research agent, copies its findings into a second agent's request, calls a pricing agent and stitches everything together. Every change in the order of steps means editing glue code.

The multiagent coordinator pattern in Claude Managed Agents (beta) gives that job to an agent. The coordinator decides the order of steps and the hand-offs between specialist subagents, and it does none of the specialist work itself.

The Claude Cookbook sales-proposal example spells out the hand-offs in the coordinator's system prompt: industry and size go to `prospect_researcher`, the reported priorities go on to `case_study_picker`, and seat count and usage tier go to `pricing_modeler`. The coordinator starts the researcher and the pricer in parallel, then runs the picker after the research returns, because the picker needs those priorities. Aisha lists her agents under `multiagent` with `"type": "coordinator"` and describes her steps the same way.